**Q: I'm an Owner on Claude Enterprise. Where do I enter our AWS KMS key?**

You do it in claude.ai. Open **Organization settings**, go to the Data and privacy page (`https://claude.ai/admin-settings/data-privacy-controls`) and find **Encryption keys**. To add the customer-managed encryption key (CMEK):

1. Click **Add key**, fill in a **Display name** and choose **AWS KMS**.
2. Tick the checkbox confirming that you have read the CMEK documentation, then click **Continue**.
3. Check that the **Organization ID for the key policy** in the dialog box is in your key policy.
4. Paste the key's ARN into **KMS key ARN** and click **Add**.

Owners and Primary Owners can do this. The key applies to the whole organization, and adding it can't be reversed.